**Organization Settings and Platform Settings in TRES Finance**

Organization Settings and Platform Settings are the two levels of configuration in TRES Finance, as the `tres-settings-management` skill for Claude Code describes them. Organization Settings apply to the entire org and include cost basis calculation, enabled features, ERP behavior, pricing sources and commit scheduling. Platform Settings apply per platform, such as Ethereum or Arbitrum, and optionally per wallet. They include commit strategy, sync date boundaries, balance diff and asset filtering.